**You are the Owner and a colleague sent a tunnel URL**

Check that the message also includes the authentication settings to pick and an OAuth client ID if there is one. For the standard connector on a Claude Enterprise MCP tunnel, you fill in the URL, check or type the name, and choose those settings. **Tunnel OAuth configuration** stays off, and **Add** finishes the job. Testing with a tool call shows whether the route works. All of this starts in claude.ai under **Organization settings > Connectors**: click **Add** or **Add connector**, take the custom connector option, and answer **Web** to any type prompt.